**The `## Open inquiries` block**

`## Open inquiries` is a block on the private Open work page of Anthropic's claude-for-manufacturing plugin, holding one pipe-separated line per open inquiry. The order is fixed: RFQ reference, customer, file on the page, `paused_at_step`, `waiting_on`, `stale_after` (an ISO date) and `bid_decision_state`.

```
- EH-RFQ-0912 | Example Hydraulics | file: inquiries/example-hydraulics-EH-RFQ-0912.intake.txt | paused_at_step: 5 | waiting_on: customer answers to Q1-Q3 | stale_after: 2026-11-17 | bid_decision_state: draft
```

With the decision state on the line, a stale check never resurfaces a declined inquiry. On quote, decline or withdrawal, the line moves to `## Closed` with the date.